A cycling-tour operator wants to keep its connection pooler, PgBouncer, but must take it out of transaction mode before self-hosted Claude Managed Agents is upgraded to 0.20.0. The developer's draft plan has one line: change the mode and reload.

The switch to session mode takes two steps, and his plan covers only part of it.

1. **Set the mode.** Set `pool_mode` to `session` in `pgbouncer.ini` or in the provider's settings. Any override for the database or the user needs the same change.
2. **Reconnect the servers.** Either PgBouncer itself is stopped and started again, or the servers are restarted right after the change.

The second step matters because of what happens without it. If PgBouncer changes mode without a restart, some API requests fail, and sessions can stop answering for several minutes unless the servers are restarted.